Cleaning up an unused-looking subagent can halt a recurring job if the job's agent still refers to it. At the next trigger, the scheduled deployment in Claude Managed Agents (beta) fails its run and becomes paused. To get it going again, a developer removes or swaps out the archived subagent in the agent, moves the deployment to the newest agent version, and unpauses. The failed run identifies this situation with `error.type: "agent_archived_error"`.